**Newcomer question: if I give a Claude API agent some tools, will Claude know which actions my app requires approval for?**

It won't. Claude doesn't know your application's security boundary, its approval policy or its UX surface. The work is divided: Claude emits tool calls, and your harness, the code you write around the model, handles them.

Because of that split, the shape of the tool calls determines what your harness can do. Suppose your app needs a user to approve outgoing email. A call to a dedicated `send_email` tool is easy for the harness to recognize and hold for confirmation. The same action sent through a bash tool arrives as an opaque command string, which is hard to gate. Design your tools so that the actions your policy covers show up in a form the harness can act on.